Reading through a Terraform file for a museum audio-guide app, a new hire can't work out where the agents will end up. The file has an unaliased provider block and an aliased admin block, plus several Claude Managed Agents resources that have no `provider` line.

The answer lies in the credential. In Anthropic's Terraform provider, resources with no `provider` line use the default, unaliased block, and that block's Managed Agents resources go in whichever workspace its credential acts in. At a terminal the credential is the active `ant` profile, which should be a workspace login.

That workspace must already exist before anyone runs a plan. If the museum team wants Terraform to create the workspace too, it needs two configurations: one that creates the workspace, and another that runs with a credential for it.